# Troubleshooting: a field is missing from a Compliance API activity

**Symptom.** An entry returned by `GET /v1/compliance/activities` lacks a field that other entries of the same type have. For the types below, the absence is expected and has a defined cause.

**`org_ip_restriction_created` has no `ip_range` or `ip_range_active`.** Activities recorded before these optional fields were added omit them. Where they exist, they give the range added to the organization's IP allowlist (such as "192.0.2.0/24") and whether it was added as active (true) or saved but inactive (false). A listed range is not enforced while it is inactive or while the allowlist is turned off.

**`org_ip_restriction_deleted` has no `ip_range` or `ip_range_active`.** The cause is the same, an activity older than the fields. On newer entries they show the removed range and whether it was active (true) or saved but inactive (false) before removal.

**`org_ip_restriction_updated` has no `ip_allowlist_enabled`.** Either the change did not turn the allowlist on or off, or the activity predates the field. Do not treat the gap as false, because false states that the allowlist is off after the change and true that it is on.

**`org_ip_restriction_updated` has no `ip_allowlist_console_enforced`.** The change concerned something else, or the entry is older than the field. When the value is true, the allowlist also governs the IP allowlist settings page. When it is false, people who can change the allowlist may reach that page from any address.

**`org_hipaa_full_configuration_enabled` has no `acknowledgement_version_label`.** This type records enablement of the unified HIPAA configuration. The label identifies the version of the acknowledgement text that an administrator was shown and agreed to, and it is absent when Anthropic enabled the configuration.